The dropdown of tool servers is missing an entry. A developer at a theater ticketing company set up a private path to the seat-map server, opened an agent session, and expected to select it, but the list doesn't show it.

That private path is an MCP tunnel, a research-preview feature of Claude Platform, and the agent MCP server picker applies two conditions. A tunnel appears only if it belongs to the same workspace as the session, and only if it has at least one active certificate. Failing either condition hides it.

Two checks settle the matter. If the tunnel has no active certificate, the developer registers a CA certificate for it. If the session was started in a different workspace, the developer opens a session in the workspace where the tunnel was created.